Your version upload got no reply, and you want to know whether to carry on or send it again. Claude Platform's Plugins API answers this through a read. Look for a version of your own among those that came after the `latest_version_id` you saved, or among those created since the first attempt if you saved nothing. A match is the stored upload, so go on with it. This lookup is the stored-upload check for Create a version, and the key needs a read scope in addition to `write:plugins`.